The Third Bridge plugin for Claude gives users a way to query the Library, which is Third Bridge's collection of expert content and data. Third Bridge characterizes this Library as best-in-class and substantial; those descriptions are its own. The stated aim of querying the Library is to let users refocus on extracting high-quality, reliable information.